**Q: If Claude for Manufacturing treats Microsoft 365 as read-only, how can it keep live dashboards? Where do they get written?**

They go to the user's Claude artifact store, not to Microsoft 365. Two of the plugin's four command-center pages, Operations and Quality, are live dashboards. The first run publishes the dashboard to the artifact store, and every later run updates it in place at the same URL, as described in the plugin's `live-dashboard.md` file. This does not break the rule that M365 is read-only by default, because the artifact store is the user's own Claude account. It is not M365, and it is not a system of record.